Exact location is a setting on the page of a custom widget in Claude for iOS (a widget Claude makes in a chat, in beta on Pro, Max, and Ultra). Turning it on gives the widget the user's exact location; by default, the location is rounded to about one kilometer. A widget that uses location can send it to Claude and to the sites the user allowed, even while the app is closed. iOS asks for location access once for Claude widgets, and the request may appear on a widget that doesn't use location.